`exec {stream}< <(...)` wrapped around `ant beta:sessions:events stream` opens the event stream of a Claude Managed Agents session (beta) on a file descriptor that a shell loop can read. In Anthropic's `ant` CLI, `--transform` takes a GJSON path that reshapes each event, and `--format jsonl` writes it as a JSON line. Here each line has the fields `type`, `text` and `err`. The loop built on this needs `ant` 2.14.1 or later and `jq`.

```sh
exec {stream}< <(ant beta:sessions:events stream --session-id "$SID" \
  --transform '{type,text:content.#(type=="text").text,err:error.message}' --format jsonl)
```